A real-estate listing assistant in Java logs each outgoing message for debugging, printing its role, its content and any additional properties. After upgrading to v3 of the Claude API's Java SDK, the role line still works while the others need attention.

`MessageParam` is now a union of user, assistant and system classes, and reading from it works as follows:

* `role()` behaves as it did in v2.
* `content()` gives a `MessageContentParam`. On `BetaMessageParam` it gives an `Optional<BetaMessageContentParam>`, because a beta system message may have no content.
* `_role()`, `_content()` and `_additionalProperties()` now sit on the class for the role.

To reach those last three, the logger first obtains the role's class through `asUser()`, `asAssistant()` or `asSystem()`. For a user message:

```java
message.asUser()._additionalProperties()
```

Beta logging must also cope with an empty `Optional` for system messages.